Separate machines that the model cannot access carry the passwords typed into the sign-in form, the browser cookies and the sign-in tokens for connected apps in Anthropic's proactive agent. Approvals and safety checks also run there. The design aims to keep these credentials out of the agent's sight, and the agent is unable to store them in its memory. Anthropic says the separation works as it does in Claude Managed Agents, its infrastructure for running agents in production, and applies it in Claude Duet.